A thinking budget larger than `max_tokens` is allowed in the Claude API under one condition. Ordinarily, manual extended thinking requires `budget_tokens` to stay below `max_tokens`, which leaves room for the response. The rule lifts when the budget spans all the thinking blocks of a single assistant turn, that is, an entire tool-use loop. The feature that gives the budget this wider scope is interleaved thinking, in which Claude thinks between tool calls.